# Glossary for an IAM policy against long-term Bedrock tokens

These terms come up when an AWS administrator stops IAM users from calling Claude in Amazon Bedrock with long-term bearer tokens.

**Bearer token.** A credential sent in place of an AWS request signature, which AWS names an Amazon Bedrock API key. The long-term type lasts until its expiration date, or forever if it has none.

**Endpoint pair.** One token is accepted by both `bedrock-mantle` and `bedrock-runtime`. Blocking it on one endpoint leaves it usable on the other, so the policy carries two Deny statements.

**Action.** The IAM operation that a statement denies: `bedrock-mantle:CallWithBearerToken` on `bedrock-mantle`, and `bedrock:CallWithBearerToken` on `bedrock-runtime`.

**Condition key.** The value that tells the token types apart. It is `bedrock-mantle:bearerTokenType` in the first statement and `bedrock:bearerTokenType` in the second.

**`StringEquals` and `LONG_TERM`.** The operator and value in each condition. The Deny applies when the condition key equals `LONG_TERM`.

**`Resource`.** Set to `*` in both statements.

**User attachment.** Placing the policy on a single IAM user, which blocks the tokens of that user only. Each long-term token generated in the Amazon Bedrock console gets a newly created IAM user, so tokens issued there afterward fall outside a user attachment.

**Service control policy (SCP).** The form the policy takes on a member account in AWS Organizations. There it reaches the tokens of all IAM users in the account, including users that are created later.

**Use versus generation.** The policy prevents calls made with long-term tokens. People can still generate such tokens, and separate policies control generation.